**I need one particular release of `ant`, not whatever the plain install line gives me. Where are versions listed, and where does the number go?**

Versions of `ant`, the Claude API's command-line tool, are listed on the GitHub releases page at github.com/anthropics/anthropic-cli/releases. Pick one there and add it to the curl install command after `sh -s`. This installs 2.24.0:

```bash
curl -fsSL https://platform.claude.com/install/ant.sh | sh -s 2.24.0
```

The only difference from the plain command, which ends in `| sh`, is the trailing `-s` and the version number. The script works on macOS, Linux and Windows Subsystem for Linux (WSL). Run `ant --version` afterward to check the installation.